"Use a different name on invoices" is a checkbox for businesses on a Claude Team plan. It lets invoices carry a name other than the one tied to the payment method. An organization Owner should check it when adding or updating the payment method, which is done in Organization settings > Billing. The company name is then entered in the "Bill to" field.